**Which file does which job in Anthropic's sample Claude Code plugin**

Plugin metadata goes in `.claude-plugin/plugin.json`, and Model Context Protocol server settings go in `.mcp.json`. Contextual guidance that the model invokes is written in `skills/example-skill/SKILL.md`, while a slash command that the user invokes is written as a skill in `skills/example-command/SKILL.md`. The older way of defining a slash command appears in `commands/example-command.md`. This division of roles is the structure of example-plugin, found in Anthropic's claude-plugins-official GitHub repository.